Whether a request names a project number or a user profile determines the access token scope needed to set encryption keys or buckets for Claude Models on Google Cloud (Google managed). With a project number, the call is `POST /v1/organizations/providers/google/projects/{project_number}/data_controls` and the scope is `org:admin`. For a single profile, the call is `POST /v1/user_profiles/{user_profile_id}/providers/google/data_controls` and the scope is `user:developer` or `workspace:developer`. A Console Admin API key can't send either of these `data_controls` sensitive actions, even when API keys are allowed to perform sensitive actions.